Running managed-agent sessions on your own machine need not mean publishing a service to the internet. In one Anthropic example the host asks the API for work by long-polling, so nothing on the machine is exposed. The command that does the long-polling is `ant beta:worker poll`, and the example is the Docker demo at `managed-agents/self-hosted-sandboxes/docker` in the claude-quickstarts repository.